**Q: Does it matter which model I pick as the judge in a Claude API eval? I figured any capable one would score the same way.**

It matters, because of self-preference: a judge from the same family as a model under test tends to favour outputs that resemble its own. Capability alone doesn't settle the choice.

The baseline rule is to avoid using the exact model under test as its own judge. When the variants you're comparing finish close together, consider going further, either with a judge from a different model family or with a small jury of several judges. Those two options are suggested specifically for close calls.